**Can I archive a deployment now and restore it later?**

*In most tools I use, archiving is a soft hide. Is it safe to archive a Claude Managed Agents scheduled deployment that I may need next quarter?*

It isn't, because archiving here is terminal. In Claude Managed Agents (beta), ArchiveDeployment stops the cron schedule and makes the deployment immutable, meaning that it can no longer be changed:

```
POST /v1/deployments/{deployment_id}/archive
```

For a deployment that you may want again, use the reversible option, which is pausing. `POST /v1/deployments/{deployment_id}/pause` suppresses scheduled triggers, and `POST /v1/deployments/{deployment_id}/unpause` resumes them from the next occurrence. Reserve the archive call for deployments that you're permanently retiring.